An article that customers cannot find does them no good, so each one should be written with search in mind. Four practices serve that aim: include common synonyms, quote error messages exactly, open with a plain-language sentence, and phrase the title the way customers speak. Anthropic's customer-support plugin gives this guidance in `/kb-article`, its skill for drafting knowledge base articles.